A help-desk technician supports staff whose machines run different Claude Code versions. One ticket says a configuration file is corrupted, so he opens it expecting broken JSON, finds it completely blank, and finds no backup. Another ticket describes an equally blank file in different words.

The version explains the gap. Before Claude Code v2.1.318, a blank `~/.claude.json` with no backup was reported as corrupted. From v2.1.318 it has its own startup message:

```text
Claude configuration file at /home/user/.claude.json was empty and no backup holds anything: starting with defaults.
```

On an older version, then, a corruption report can describe a blank file. For the user who saw the newer message, he sets up the contents again, such as `user` and `local` scope MCP servers through `claude mcp add`, and has the user sign in if asked.